Consider twelve tools copied from an internal Model Context Protocol (MCP) server onto a Claude Managed Agents (beta) agent as custom tools, with no policy set on any of them. All twelve get `always_allow`, the custom tool default, even though the MCP toolset would have defaulted to `always_ask`. Each of the twelve declarations should carry an explicit policy of its own. In C# and Go the field for this is `PermissionPolicy`, Java and PHP write it `permissionPolicy`, and its base spelling is `permission_policy`.